A trip through a comic-book publisher's pipeline involves several agents: one runs the job and hands lettering and continuity checks to others. In his terminal the developer sees the handoffs and the replies, yet not the threads in which those other agents work.

That matches how `ant beta:sessions connect` (`ant` CLI 1.32.0 or later) treats a multiagent Claude Managed Agents session. The terminal view follows only the primary thread, which includes the messages exchanged between the agent that the session runs and the agents it delegates to. The browser viewer follows every thread:

```bash
ant beta:sessions connect sesn_011CZkZAtmR3yMPDzynEDxu7 --web
```

Switching costs him no control. Sending messages, interrupting the agent, and allowing or denying tool calls work in the browser as well as in the terminal.